Before any scoring can start, a developer testing Claude on support tickets needs a prepared set of test cases to run against. With those ready, two questions drive the measurement: whether the predicted intent matches the real one, and what each classification costs. These correspond to accuracy and cost per classification, the key metrics in Anthropic's example ticket routing evaluation. Where other factors matter to the product, further axes of assessment might have to be added.